Three QA contractors at a pet-sitting marketplace have been borrowing the lead developer's laptop to try the new login, since his account is the only one that gets in. Each of them can have access of their own.

The marketplace uses Sign in with Claude (in beta), and its OAuth app is still in testing, so only listed test users can sign in. Colleagues need a place on that list like anyone else. In the Claude Console, he opens the app's **Settings** tab and finds **Test users**. For each contractor, he types the email address of that person's Claude account and clicks **Add**. He finishes with **Save changes**.

The list holds up to 10 people. Addresses must match the account exactly apart from letter case, so `name+test@example.com` and `name@example.com` count as different addresses.